**`ip_allowlist_cannot_remove_last_range`**

`ip_allowlist_cannot_remove_last_range` is an error of the Claude API's beta IP Allowlist, which manages an organization's list of IP ranges. It has HTTP status 400 and means that the list cannot be empty while it is enforced.

```
error_code: "ip_allowlist_cannot_remove_last_range"
details: BetaIPAllowlistCannotRemoveLastRangeErrorDetails
```

There are two ways to resolve it: add a range to the list, or turn enforcement off first.